**Q: I wrote my parser assuming every collaborator on a Claude project is a person with a user ID. Some entries from the Compliance API don't have one. What's going on?**

Not every collaborator is a person. The Claude Compliance API's List project collaborators endpoint (`GET /v1/compliance/apps/projects/{project_id}/collaborators`) returns principals, meaning whoever was granted the role, in its `data` array as a discriminated union: the `type` field tells you which shape each entry has. There are four values:

- `"user"`: an individual user
- `"group"`: an RBAC (role-based access control) group
- `"organization"`: the whole organization
- `"organization_role"`: all holders of a specific organization-level role

Branch on `type` first, then read the identifying field for that shape. Only `"user"` entries carry `user_id`.